**Citations, uncertainty signaling, constrained generation and generator-verifier loops**

Citations, uncertainty signaling, constrained generation and generator-verifier loops are four product features that Claude Academy's AI Capabilities and Limitations course identifies as mitigations. They address a limitation of Next Token Prediction, the mechanism by which generative AI writes word by word according to what tends to follow what, and which produces fabrication along with fluency. These features exist specifically to push that limitation further out.